**Best practices for plugin users in plugin-dev's MCP authentication reference**

The plugin-dev MCP authentication reference also addresses the people who use Claude Code plugins that connect to Model Context Protocol servers. It gives them six practices:

1. Set environment variables before using the plugin.
2. Keep tokens secure and private.
3. Rotate tokens regularly.
4. Use different tokens for dev and prod.
5. Don't commit `.env` files to git.
6. Review OAuth scopes before authorizing.